For someone who wants AI to produce a presentation and then wants the slides in PowerPoint, the Claude marketplace lists a plugin for that purpose. It generates presentations and slides with AI, supports export to PowerPoint, and is attached through the "Add to Claude" option on its listing page. The name of the plugin is SlidesGPT.